A grant-writing service wants each draft checked against a list of criteria and reworked. Its developer has written a loop by hand: ask the agent for a draft, score it, send feedback as another chat message, repeat. Claude Managed Agents has an event that starts this kind of process in a session. Sending `user.define_outcome` begins a rubric-graded iterate loop, in which the work is graded against a rubric (a set of criteria) and iterated on.

The event is sent like any other client event, with `POST /v1/sessions/{id}/events` or, in the Python SDK, `client.beta.sessions.events.send(session.id, events=[...])`. It fits the service because the grant criteria already amount to a rubric. A plain `user.message` sends a user message, while `user.define_outcome` is the event type that starts the graded loop.